Hana, a computer science student, ran `git worktree add ../project-feature-a -b feature-a` and now has a second folder beside her project. She isn't sure how to get Claude Code working in it, or how to tidy up once the assignment is finished.

The folder is a git worktree, a separate working directory with its own files and branch. No special flag is involved for one made by hand. She changes into it and starts Claude Code:

```bash
cd ../project-feature-a
claude
```

To see which worktrees the repository has, she runs:

```bash
git worktree list
```

When the work is done, she removes the folder through Git:

```bash
git worktree remove ../project-feature-a
```

If the worktree has uncommitted changes or untracked files, the removal needs `--force`. If git refuses because the worktree is locked, she runs `git worktree unlock` on it first.